**Q: Most of my Claude Code turns are quick, but every so often one drags and costs noticeably more. What am I doing to cause that?**

You probably invalidated the prompt cache, the server-side store that lets a request reuse already processed context. Nine actions in Claude Code can make the next request miss part or all of it:

- switching models
- changing effort level
- turning on fast mode
- connecting or removing an MCP server
- enabling or disabling a plugin
- denying an entire tool
- compacting the conversation
- accumulating many images
- upgrading Claude Code

The penalty is paid once. That single turn runs slower and costs more, and then the new prefix (the start of the request that caching matches against) is cached. Most of these actions can be avoided in the middle of a task.